A helpdesk lead is asked for his company's top-level Claude organization ID ahead of a move to a central admin console. Later, after a rebrand, he is asked to fix the old company name that shows in the organization switcher.

Both requests concern the parent organization, which represents the company in Claude centralized management, a beta on Enterprise plans. Before enrollment, the parent organization ID can be copied from Organization settings > Organization and access in Claude, or from Settings > Organization in Console. Once the parent is enrolled, the General page of the console at admin.claude.com also shows the ID. That page is where a parent owner or admin changes the parent organization's name, and the name appears wherever the parent is named, including the organization switcher. He needs one of those roles to rename it himself.